Covered Models, the Claude models that Anthropic designates for additional safeguards because of their capabilities, need safeguards that work over a retained window of usage data. Checking one request at a time is not sufficient for these models. The reason is that some forms of misuse only become detectable when many requests are looked at together. Claude Fable 5.1 and Claude Mythos 5.1 are examples of models under this designation.